The chat summary of the cash-flow-snapshot skill, from Anthropic's small-business plugin, follows a fixed shape. It opens with a title line, "Cash Flow Snapshot — <date range>", then lists the sources used and the opening balance with its as-of date, or "none on file — net change only". A table follows, with rows for 30-day, 60-day and 90-day net and columns for Expected, Low and High. Risks close the summary as a short bulleted list under "⚠ Risks flagged: <count>". Every amount carries the business's currency code, such as AUD, and never a bare symbol.